Opening the Billing settings is not the only way to begin converting a monthly Claude Team subscription into an annual one. An Owner or Primary Owner has a second starting point for the same change: going to /upgrade and clicking the "Switch to Annual plan" button found there. A confirmation screen with the total cost of the upgrade follows.